**Records in the compliance activities response don't all have the same fields. How is my parser supposed to know what it's looking at?**

Read the `type` field of each record. The Claude Compliance API's `GET /v1/compliance/activities` returns its activity records in the `data` array, and that array can mix many kinds of activity. The `type` value names the activity and determines which additional fields come with it.

A record whose `type` is `abuse_decision_received`, for example, reports an external anti-abuse service's decision about a sign-in or sign-up attempt. It carries a `decision` field of `blocked` or `unspecified`. Have your parser branch on `type` first, then read the fields that belong to that activity.